**Questions and answers: feedback loops in the AI-native SDLC playbook**

*Where do the practices in this playbook come from?*
"The AI-native SDLC playbook" is a Claude Academy course that presents several best practices of Anthropic's Applied AI team. Work with customers inspired them. They concern integrating Claude across each stage of the software development lifecycle (SDLC), so that development accelerates and processes run faster.

*What happens when the agent's setup is changed?*
The evals, meaning evaluations, are rerun. In the playbook this happens whenever the setup changes, and the course explains how it works.

*What happens when something shifts in production?*
When a production metric moves outside its normal range, that event becomes a new intent.md file. The new file restarts planning.

*What is intent.md?*
It is a brief file under version control that sets out what is wanted, why, and under which constraints. The playbook uses it as the input to a working session with Claude, and one such session produces a requirements and design spec.

*How do the two loops differ?*
They have different triggers and different results. A change to the agent's setup leads to a rerun of the evals. An out-of-range production metric leads to a new intent.md and sends the team back to planning.